The phrase "highest-rated MCP for professional presentation makers" appears on the Claude marketplace as a plugin's description of itself. It belongs to Plus AI MCP, the plugin that lets users make and edit PowerPoint decks with Plus AI from inside Claude. The superlative is a statement made by the Plus AI MCP listing and should be attributed to it.